Elicitation is a capability of Model Context Protocol (MCP) servers that support it, described by Anthropic in the Claude changelog. With elicitation, a server can stop partway through a call and ask the user for input in one of two ways: by showing a form or by sending a link. The server then picks up where it left off.